`/doctor prompt-audit` is a command added in Claude Code 2.1.283. It audits your CLAUDE.md files, skills, agents and commands for prompting patterns written for older models, and it can be typed in either of two ways:

```
/doctor prompt-audit
/checkup prompt-audit
```

The release also improved `prompt-audit` on Claude Code configuration. Stale paths, stale commands and contradicting instruction files lead the report, and thinking keywords that Claude Code documents are kept.